Priya is building an MCP server for a travel agency. Her booking tool can't finish until the traveler picks a seat, so she has been returning a half-finished answer and hoping the tool gets called again.

On a modern-era connection, meaning MCP's 2026-07-28 revision, multi-round tool results (MRTR) cover this. Instead of a final result, the tool returns `input_required` with a request embedded in it. That request can be an elicitation, a sampling request, or a `roots/list` request; asking the traveler for a seat is an elicitation.

The client answers the embedded request and then retries the `tools/call`. Each retry uses a fresh JSON-RPC id, and the cycle repeats until the call reaches `complete`. MRTR belongs to the modern era, so when Priya tests it in the MCP Inspector she must change **Protocol Era** from its default, `legacy`, to `modern` or `auto`.